**Some Access Transparency checkpoints in our archive have one signature line and later ones have two. Is the older batch damaged, and will `axt-verify` cope?**

Check the dates. Checkpoints are the signed statements that commit to the contents of Anthropic's transparency log (beta). Those served before February 5, 2027, have an ECDSA signature and nothing else. Those served from February 5, 2027, have two signatures, one from the ECDSA key and one from the ML-DSA-65 key. A single line on an earlier checkpoint is therefore the normal form.

If `axt-verify` is your verification tool, this change asks nothing of you. It checks the signatures from the keys built into the release you run. A verifier you maintain yourself is different: it must accept more than one signature line before that date.